**Can Claude help my team during incidents in Slack, or would it replace our pager rotation?**

It helps without replacing anything. Claude Tag on-call is the feature that puts Claude on call with your team for incident response in Slack. Claude can watch your monitoring tools and post what it finds, or it can join your incident channels and investigate alongside the people working the problem. Your team keeps its own on-call rotation, and Claude works next to whoever is on call at the time. The feature is available on the Team and Enterprise plans, and it's set up for the whole organization at `claude.ai/oncall`.